An engineering manager at a small game studio is preparing an onboarding session. His programmers keep asking what an AI coding tool would do in their everyday work, what good habits look like on Google Cloud, and whether other developers have already raised the same doubts. All three subjects appear in "Ship Code Faster with Claude Code on Vertex AI", an on-demand technical webinar on Anthropic's claude.com site. It explains Claude Code's core capabilities and how they map to real development workflows. It covers best practices for building with Claude Code on Google Cloud. It also answers some of the top developer community questions about building with Claude on Vertex AI; the promise is for some of those questions, not every one. The manager can play the webinar for the team, then collect whatever questions remain unanswered afterward.